**`sessions.resources.list` as the first step of token rotation (Claude Managed Agents, Ruby)**

`client.beta.sessions.resources.list(session.id)` returns the resources attached to a session in the beta Claude Managed Agents API, and it supplies the resource ID needed to rotate a mounted GitHub repository's token. The second step is `client.beta.sessions.resources.update`, which takes that ID positionally, plus `session_id:` and the new `authorization_token:`. The Ruby code below uses `listed.data.first.id`, which assumes that the repository is the first entry.

```ruby
listed = client.beta.sessions.resources.list(session.id)
repo_resource_id = listed.data.first.id

client.beta.sessions.resources.update(
  repo_resource_id,
  session_id: session.id,
  authorization_token: "ghp_your_new_github_token"
)
```